Someone using Claude Console as an individual account has a step to finish before an Admin API key can be created: setting up an organization at `platform.claude.com/settings/organization`, the Organization settings page. Once a Console organization exists, its token usage and cost can be queried through the beta Usage and Cost Analytics API. Those requests authenticate with a Console Admin API key or another Admin API credential, such as an `org:admin` access token.